Async compaction is the common name for background compaction, a beta technique on the Claude API. The application asks for an on-demand summary of the conversation, lets the conversation continue on its full history, and swaps in the compaction block (the returned summary) once it arrives. Compared with the regular compaction loop, two things change: the request runs alongside the conversation, and the swap is held until the block is back. The compaction request, the block, the way the conversation continues from the summary and the handling of a missing summary or an error are all identical.